**What kinds of messages will Claude Duet send me during a normal day?**

Claude Duet (research preview) sends four kinds, all in your main thread. The morning brief looks across your email and calendar, picks what most needs your attention, and can start first steps such as drafting replies for you to review. Task updates arrive through the day, covering work in progress and following up on threads that have gone quiet.

The third kind is something it noticed: between tasks it checks your connected apps every few hours and messages you when something needs you, so an urgent item can land between checks. Last are approval requests, sent when it checks with you before an important action like sending an email or making a purchase.